**Does the copy tool matter when moving MCP tunnel images in-house?**

*Any tool that gets the Claude Enterprise MCP tunnel stack's release into our registry should do, right? I'd verify it once it lands.*

Both assumptions need adjusting. Verification comes first, and it happens at the public addresses, before you copy anything. Then copy the release by digest, with a tool that leaves the digest unchanged. `crane copy` is one such tool.

On Helm, you set only `repository` for plain copies so that the chart's digests apply to them, which is where an unchanged digest counts. Once the copies are in place, point the deployment at them, and remember to copy the new images before each upgrade.